Cache breakpoints generated automatically lowered cost per task in Anthropic's tau2-bench retail test on earlier models, with a pass-rate dip smaller than the variation among identical runs. They came from a Claude Code command that profiles token spending and works through the cost levers in sequence, beginning with caching. It belongs to the Claude API skill and runs before any search:

```text
/claude-api cost-optimize
```

Afterward, switch to the directory containing the evaluation and start the search:

```text
/claude-api hillclimb
```